Code that keeps a Claude prompt cache warm by replaying whatever request was sent last needs one check. If that last call was a compaction request from compaction on demand, setting `max_tokens` to 0 and sending it again leads to a rejection from the Claude API. The field to look for before replaying is the top-level `compaction` parameter, which a `max_tokens: 0` request may not carry.